`history.md` is a per-matter file of recent events that the `/oc-status` skill reads for context when drafting status emails to outside counsel. The skill, part of the litigation-legal plugin in Anthropic's claude-for-legal repository, does not modify that file. If outside counsel's response surfaces new events, they are logged with a separate command:

```
/matter-update [slug]
```